A read timeout on the model gateway, or on one of its proxies, is what needs raising when a non-streaming self-hosted Claude Managed Agents server fails only on long replies. Match the timeouts of both the gateway and the proxies to `limits.model_call_timeout`, which is 20 minutes by default. Non-streaming here means the `gateway` provider with `inference.gateway.streaming` off. A server that streams needs a different fix, which starts with disabling buffering in the gateway.